**Claude declined one request partway through a threaded chat. What state do I change so the conversation can carry on?**

When you manage Claude Messages API message threads yourself (beta `message-threads-2026-08-12`), a reply with `stop_reason == "refusal"` ends that thread. Clear the stored response id, return the reply, and skip adding the turn to your local history. With no id to continue from, the next turn sends the full conversation again. On that turn, leave out or rephrase the refused messages. One thing can't be dropped: if the history ends with a pending `tool_use`, it still needs its `tool_result`. In Python, run this check before recording anything:

```python
if reply.stop_reason == "refusal":
    previous_id = None
    return reply
```